Before a team shows "Link your Claude organization" with the Claude logo in its app, it has to check which uses of the name and logo are permitted. For this button, the one that leads to the Linked billing approval in Claude Platform OAuth (prerelease software in beta, subject to change), the governing document is the Linked Billing Beta Terms. The team can read it at https://www.anthropic.com/legal/linked-billing-terms.